**Looking up the name, size and creation time of a generated file**

To learn what a skill-generated file is called, how large it is and when it was created, the October 14, 2025 Claude Cookbook Skills tutorial (Python, beta Skills feature) reads three keys: `filename`, `size` and `created_at`. For display in KB, `size` is divided by 1024. The keys are accessed only after an `if info:` check passes.

```python
from file_utils import get_file_info

info = get_file_info(client, file_id)
if info:
    print(info["filename"], f"{info['size'] / 1024:.1f} KB", info["created_at"])
```

The metadata is supplied by `get_file_info(client, file_id)`, part of the cookbook's own local `file_utils` module.